**I print `content[0]` after a web fetch request and only get "I'll fetch the content from the article…". Where's the actual answer?**

Further down the array. In a Claude Messages API response with one web fetch, a sample `content` array holds these blocks in order:

1. A `text` block in which Claude says it will fetch, which is what you printed.
2. A `server_tool_use` block with `name` set to `web_fetch` and the `url` in its `input`.
3. A `web_fetch_tool_result` block, whose `tool_use_id` equals the `id` of the `server_tool_use` block.
4. Claude's analysis as `text` blocks, carrying citations if you enabled them.

Read the text blocks after the result. The analysis can be split across several of them, so collect them all.